An instruction stated three times in a Claude API prompt can be reduced to one statement, and a detail that the task does not need can be deleted. Both edits lower the token count and therefore the response time. A sentence that makes the intent understandable is different: Claude has no context on the use case, and unclear instructions might not lead it to the intended inferences. Anthropic sums up this balance as "be clear but concise."